**Why a channel rule may not deliver a federated connection (Claude Tag)**

Suppose an admin relies only on a channel rule to give a Slack channel a federated connection, and the channel includes a guest. Claude's request can still fail with an error such as HTTP 502 `injection failed: this connection isn't available in this channel`. One cause in Claude Tag is the place where the bundle holding the connection is attached. A channel rule by itself doesn't suffice for guest channels, Slack Connect channels, or channels shared across Enterprise Grid workspaces.